**Q: When is the Zoom plugin's Linux Meeting SDK skill the right fit?**

The `meeting-sdk/linux` skill in the partner-built Zoom plugin (anthropics/knowledge-work-plugins) names three requirements it is meant for. The first is a visible bot that joins a real Zoom meeting, appearing as a participant. The second is a bot that captures raw media on its own, taking the audio and video itself. The third is a bot that joins and then triggers a cloud-recording workflow managed by Zoom. So the skill is not limited to bots that do their own recording: a bot that only joins and hands recording over to Zoom's cloud still falls within its scope.